Priya, a platform engineer, inherits an Anthropic organization where a colleague already arranged for trace data to flow into the team's monitoring backend. She wants her infrastructure code to look up that arrangement so she can see where the data goes and for which workspaces.

Anthropic's Terraform provider, installed from the source address `anthropics/anthropic` and currently in public beta, has a data source for this: `anthropic_telemetry_destination`. It reads an OpenTelemetry destination, which consists of an OTLP/HTTP endpoint, the request headers sent with every delivery to it, what the exported spans contain, and which workspaces it covers.

```hcl
data "anthropic_telemetry_destination" "monitoring" {
  destination_id = "tdst_..."
}
```

Because the provider is beta pre-release software, Anthropic warns that breaking changes may require updates to her configuration.